Athenz is an open-source product that can fill both token roles in the Model Context Protocol (MCP) Enterprise-Managed Authorization extension. The token is the ID-JAG (Identity Assertion JWT Authorization Grant), which an enterprise identity provider issues and an MCP server's authorization server accepts. The ZTS component of Athenz issues ID-JAGs through token exchange and accepts them through the JWT bearer grant. Both roles carry the label Available, meaning a production release with no pre-release label.